**Q: When oncall-kit suggests a new alert rule, what do I actually receive, and who puts it into our monitoring tool?**

You receive something you can paste. Anthropic's `oncall-setup` skill asks during the Interview phase which alerting tool proposals should target and in what native form: monitor JSON, Terraform, PromQL or UI steps. Prose proposals are not acceptable output, because a proposal has to be installable by a human in under a minute.

In the default install mode, Claude drafts and a human installs. As the skill puts it, "the paste is the permission". This keeps the kit fully read-only, so the claim "no write credentials to monitored systems" holds without qualification. An opt-in alert-editor extension is the alternative mode.